**Diff panel actions in Claude Code and their contexts**

The diff panel actions are Claude Code keybinding actions that control the diff panel, which `/diff` opens in fullscreen rendering. A context in `~/.claude/keybindings.json` names the place where a block of bindings applies, and these actions are split across two contexts. `app:cycleDiffBase` belongs to `DiffPanel`, a context that is active while the panel is open. The remaining five are in the `Global` context: `app:toggleReplTab`, `app:diffFileListUp`, `app:diffFileListDown`, `app:toggleDiffNoiseFilter` and `app:toggleDiffPreSession`.